# The life of a work item: claimed, serviced, interrupted

When a Claude Managed Agents environment is `self_hosted`, work waits in a queue at Anthropic until a worker on your infrastructure takes it. The SDK class for such workers is imported in Python like this:

```python
from anthropic.lib.environments import EnvironmentWorker
```

## Claimed

`EnvironmentWorker` packages a cycle of polling, dispatching and executing tools. Its `.run()` method repeats that cycle until cancelled, claiming items along the way. The mid-level poller is the other component that can claim. A `run_one()` method for taking a single item is not part of the class.

## Serviced

An item that was claimed elsewhere can be handed to `.handle_item()` (`.handleItem()` or `.HandleItem()`, depending on the SDK), which services that one item and never polls. Inside a container launched by `ant beta:worker poll --on-work`, the call can be left empty, since missing arguments fall back to environment variables such as `ANTHROPIC_WORK_ID`. Should the item turn out not to be session work, the method ignores it and force-stops it without extra code from you.

## Interrupted

An always-on Python worker may be told to stop partway through an item. Memory stores are kept by Anthropic and copied into the sandbox for the session, so changed memory files have to be uploaded. Cancelling the task lets the worker stop the item and do that upload before exiting, whereas killing the process does not. Given a constructed `worker`, inside an async function:

```python
task = asyncio.create_task(worker.run())
loop = asyncio.get_running_loop()
for signum in (signal.SIGINT, signal.SIGTERM):
    loop.add_signal_handler(signum, task.cancel)
with contextlib.suppress(asyncio.CancelledError):
    await task
```